Hundreds of staff reach a transit-timetable server through one shared gateway that Callum administers. Everyone receives the identical timetable, yet the gateway forwards each request because each person carries a different access token. Callum wants to know when one stored copy may serve them all.

The Model Context Protocol (MCP), version 2026-07-28, answers through the `cacheScope` field on cacheable results such as `ReadResourceResult`, the result of `resources/read`. A value of `"public"` states that the response does not contain user-specific data. Any client or intermediary, such as a shared gateway or a caching proxy, MAY then cache the response and serve it across authorization contexts.

When the timetable arrives with `"cacheScope": "public"`, Callum's gateway is permitted to store it once and give it to callers with different tokens. The permission does not extend to results marked `"private"`, whose caches MUST NOT be shared across authorization contexts.